**Self-test: Claude vision models, platforms and image reuse**

Vision is the stable Claude feature for sending images to the model. A base64 source embeds the encoded image in the request, a URL source points to an image online, and a `file_id` source names an image uploaded to the Files API.

**1. A team uses `claude-haiku-4-5-20251001` for one task and `claude-mythos-preview` for another. Can both receive images?**
Yes. The supported models are `claude-opus-4-5-20251101`, `claude-haiku-4-5-20251001`, `claude-sonnet-4-6`, `claude-opus-4-6`, `claude-opus-4-7`, `claude-opus-4-8`, `claude-mythos-preview`, `claude-sonnet-5`, `claude-opus-5`, `claude-mythos-5`, `claude-fable-5`, `claude-mythos-5-1`, `claude-fable-5-1`, `claude-mythos-5-2`, `claude-fable-5-2`, `claude-haiku-5-5`, `claude-sonnet-5-5`, `claude-opus-5-5`, `claude-sonnet-5-6` and `claude-opus-5-6`.

**2. A logo appears in hundreds of separate Claude API requests. Which source fits?**
A `file_id`. The Files API is meant for images used repeatedly and for avoiding encoding overhead: upload the logo once, then cite the returned ID in later messages and stop resending base64 data.

**3. The same application moves to Claude Models on Google Cloud (Google managed). Does that answer hold?**
No. That platform accepts base64 sources alone, which excludes both `file_id` and URL sources, and its request size limit is lower than the Claude API's. Amazon Bedrock is also base64-only.

**4. A developer says "Google Cloud is base64-only for Claude." What is imprecise?**
Two Google Cloud platforms offer vision as stable. The base64-only rule is stated for the Google-managed one, while Claude Models on Google Cloud (Anthropic managed) carries no such note.

**5. True or false: Claude prompts must place images before text.**
False. Image-then-text is the preferred layout and gives models such as `claude-opus-5-6` their best results, but images placed after or between text still perform well.